**Maintainer requirements (MCP Contributor Ladder)**

Maintainer status in the Model Context Protocol (MCP) project has six requirements under SEP-2148 (Final, created 2026-01-15):

- at least 6 months as a Member with sustained, high-quality contributions
- demonstrated leadership in working groups or significant initiatives
- shown ability to represent MCP's interests above an individual employer's or organization's
- deep understanding of the MCP vision, roadmap and design principles
- understanding of how the area affects real-world AI integration and model interaction patterns
- completed security and governance onboarding

The 6 months are a minimum and do not guarantee advancement.